The file named by `ANTHROPIC_IDENTITY_TOKEN_FILE` is read again by the Anthropic SDK each time it performs a Workload Identity Federation token exchange, trading an identity provider's JWT for a short-lived Claude API access token. When the platform replaces the file's contents, the next exchange uses the new JWT automatically. Projected tokens suit this behavior. Kubernetes service-account tokens, for example, rotate well before the expiry recorded in their `exp` claim.